Nine kinds of requirement make up the list of conditions a supplier may have to meet before shipping a part. Five concern registrations and submitted documents: certification, material certification, first article inspection, PPAP submission (PPAP being the automotive production-part approval package) and certificate of conformance. The remaining four are right of access, change notification, record retention and lot traceability. These nine quality clauses form the clause table in `quality-clauses.md`, the reference file used by the supplier-quote-request skill in the Claude for Manufacturing plugin.